Timing matters when an application downsizes large desktop captures for Claude: the moment to do it is ahead of the first request that includes them. The reason is a rule that takes effect later in a computer use conversation. At 20 images or fewer the ordinary size limits apply, and beyond 20 each image in the Claude API request must meet a stricter width and height limit. Captures up to 1920x1080 already comply with that stricter limit.